`anthropic.Anthropic()` creates the Python SDK client used below to pre-warm a shared system-prompt cache for `claude-opus-5-6`. Run it before users arrive. `max_tokens=0` suppresses output, the `cache_control` breakpoint sits on the system block, and `"warmup"` is a placeholder that is never answered.

```python
client = anthropic.Anthropic()

prewarm = client.messages.create(
    model="claude-opus-5-6",
    max_tokens=0,
    system=[
        {
            "type": "text",
            "text": "You are an expert software engineer...",
            "cache_control": {"type": "ephemeral"},
        }
    ],
    messages=[{"role": "user", "content": "warmup"}],
)
print(prewarm.stop_reason)  # "max_tokens"
print(prewarm.content)  # []
```

The stop reason prints as `"max_tokens"` and the content as `[]`.